**One session thinks it through, the next carries it out**

Take a code refactoring job in which the steps should be laid out before any work begins. With Claude Managed Agents (beta), your client starts a session that does nothing but planning, and afterward starts a second session to execute what was planned. Sequencing the two is the client's responsibility. Developers arriving from the Claude Agent SDK will recognize the purpose: this two-session pattern stands in for the SDK's plan mode.